Keeping sign-in and code in the same environment matters for Windows developers who use the Claude API from a terminal. If the CLI sign-in happened within Windows Subsystem for Linux (WSL), the code belongs in WSL too, because that is how it finds the sign-in. The CLI in question is `ant`, which gets into WSL through `curl -fsSL https://platform.claude.com/install/ant.sh | sh`.